**Shape of one entry in a PHP Message Batch?**

*Claude API, PHP SDK, Message Batches. Where do model and token limit go in each item of `requests:`?*

They go inside `params`. A request entry for `$client->messages->batches->create()` is an array with two keys. `customID` is your own identifier for the request, and `params` is a nested array holding the message parameters, such as `model`, `maxTokens` and `messages`.

```php
['customID' => 'req-1', 'params' => [
    'model' => 'claude-opus-5-6',
    'maxTokens' => 1024,
    'messages' => [...],
]]
```

A second entry follows the same layout with its own identifier, for example `req-2`, and its own `params` array. The `customID` comes back on the result entry, which is how you tell which answer belongs to which request.